**Deploying the Agent SDK Kubernetes cookbook to your own cluster**

Deployment of the Claude Agent SDK Kubernetes hosting cookbook to your own cluster has four steps. Step 1 builds and pushes the `agent`, `gateway` and `egress-proxy` images to a registry held in `$REG`. Step 2 runs `./generate-certs.sh` for the egress proxy's TLS certs. Step 3 creates the `claude-agent` namespace, its secrets and its config. Step 4 applies every manifest with the registry substituted:

```bash
for f in manifests/*.yaml; do
  sed "s|REGISTRY_URL|$REG|g" "$f" | kubectl apply -f -
done
```